**Is the F1 in Anthropic's RAG notebook a mean of per-question F1 scores? My number doesn't match.**

It isn't, which may explain the gap. In the Claude Cookbook guide "Retrieval augmented generation", the Python function `evaluate_retrieval` calculates precision and recall for each query, where true positives are retrieved links that appear among the correct links:

```python
precision = true_positives / len(retrieved_links) if retrieved_links else 0
recall = true_positives / len(correct_links) if correct_links else 0
```

An empty denominator yields 0. F1, the harmonic mean of precision and recall, is then calculated a single time from the two averages:

```python
f1 = (
    2 * (avg_precision * avg_recall) / (avg_precision + avg_recall)
    if (avg_precision + avg_recall) > 0
    else 0
)
```

No per-query F1 exists in this code, so averaging your own per-question F1 values can give a different figure.